`CMA_SERVER__API_KEY` is the entry in `.env` that holds the server API key of a self-hosted Claude Managed Agents Docker Compose stack, the key that your applications send to the server. The `ant` CLI reads its key from `ANTHROPIC_API_KEY`, so you copy the value there and set the base URL to the local server. Run both commands from the release's `compose` directory, in a terminal kept for `ant`:

```bash
export ANTHROPIC_BASE_URL=http://127.0.0.1:8400
export ANTHROPIC_API_KEY=$(grep '^CMA_SERVER__API_KEY=' .env | cut -d= -f2)
```

The Claude API key does not go in this shell variable. The server uses that key for its own model calls.